**Why step-up authorization can miss a scope on a Python MCP server**

A client refused with `403` for a missing scope may authorize again and still come back without that scope. Some Model Context Protocol (MCP) clients ask only for the scopes they hold already, so this step-up attempt might not add the needed one. After a `401`, clients have another place to look: `scopes_supported` in the server's Protected Resource Metadata. Both behaviors trace to the MCP Python SDK leaving `scope` out of its challenges.